Using a US likelihood-of-confusion test for a country outside the US, EU and UK would produce "a wrong answer that looks right." For that reason Claude is to state the gap openly and let the user pick among (a) a search by Claude for the standard that applies, (b) routing to a trademark specialist for that jurisdiction, and (c) marking the jurisdiction out of scope. Quietly defaulting to US doctrine is prohibited by this rule, which belongs to `/ip-legal:clearance` in Anthropic's claude-for-legal repository.